# How to turn off Claude Code telemetry for a whole organization

Claude Code reports operational telemetry to Anthropic unless someone turns it off. That default covers every session that uses the Anthropic API, including sessions that reach it through an LLM gateway or a custom `ANTHROPIC_BASE_URL`. Asking each developer to export a variable in their shell leaves the result up to each person. An administrator can instead use managed settings, the organization-deployed settings that Claude Code applies above user, project, and local values.

**1. Put the variable in the `env` block.** Add `DISABLE_TELEMETRY` to `managed-settings.json`:

```json
{
  "env": {
    "DISABLE_TELEMETRY": "1"
  }
}
```

Everyone the policy reaches gets this value.

**2. Place the file on each machine.** The location depends on the operating system:

- macOS: `/Library/Application Support/ClaudeCode/managed-settings.json`
- Linux and WSL: `/etc/claude-code/managed-settings.json`
- Windows: `C:\Program Files\ClaudeCode\managed-settings.json`

MDM (mobile device management) is the other way to get the variable onto developers' machines. Server-managed settings, which arrive from the claude.ai console or a gateway, are not sufficient alone, because some sessions skip them. Use MDM or the file even when the variable is already in server-managed settings.

**3. Confirm that the file loaded.** Run `/status` in Claude Code in a terminal on one machine and look for this line:

```text
Setting sources: Enterprise managed settings (file)
```

Developers have nothing to accept. With a value of `1`, Claude Code applies `DISABLE_TELEMETRY` without showing the user the approval dialog.